The eval used in `/claude-api hillclimb` should measure the outcome that the developer is trying to improve in a Claude-powered app. Hill-climbing means running the eval, changing the app and repeating in order to move a number, such as quality up or cost or latency down. A behavior that is merely assumed to correlate with the goal is not enough as the thing being scored. This check belongs to the first step of the flow, alongside confirming that the eval script runs.